Marcus builds firmware tools and wants his Claude Code setup to read the team's plugin catalog from the `stable` branch, while the repository's default branch holds work in progress.

The `ref` field does this. It belongs to marketplace sources of type `github` and `git`, the objects that tell Claude Code which repository holds `marketplace.json`. If `ref` is left out, Claude Code uses the repository's default branch.

```json
{ "source": "github", "repo": "acme-corp/plugins", "ref": "stable" }
```

Besides a branch, `ref` accepts a tag or the full lowercase SHA of a commit that is on a branch or tag. Two limits apply to SHAs. They need Claude Code v2.1.324 or later, and Claude Code refuses a SHA for a marketplace that has a reserved name, `claude-plugins-official` being one example.